**Memo to a product team: getting your service's tools into an agent**

You asked how agents could open and update records in your team's service. On self-hosted Claude Managed Agents, the route is a Model Context Protocol (MCP) server, which gives agents tools for working in another system. It fits your case, and it would equally fit an internal tool that can be reached only from our network. Our server makes the connection from inside that network, so you don't need an MCP tunnel.

**Access.** If you're a member of a Claude Console organization that already has self-hosted Claude Managed Agents, sign in to the Claude Console and switch to it. Otherwise, access is requested from the Anthropic account team.

**Why you need the administrators first.** The server talks only to MCP hosts named in `mcp.allowed_hostnames`. That allowlist begins empty, so your host is unreachable until someone adds it.

**Who does what, in order:**

1. You send us the exact hostname of your MCP server and tell us whether the host runs other services.
2. We add it to the settings file, with the port if it does:

   ```yaml
   mcp:
     allowed_hostnames:
       - mcp.example.com:443
   ```

3. We apply the change.
4. You add the MCP server's URL to the agent with the MCP connector and save.

Please wait for our confirmation before step 4. Saving while the host isn't allowed returns a `400` error with the message `MCP server URL host "{host}" is not allowed`.